**Q: Production pins one particular version of our custom Agent Skill. If someone deletes the Skill itself, does that pinned version survive?**

It doesn't. On the Claude API, deleting a Skill takes all of its versions with it, including the one your requests name by its `skver_...` version ID. In the Python SDK, this one call removes the Skill and every version:

```python
import anthropic

client = anthropic.Anthropic()

client.skills.delete(skill_id="skill_01AbCdEfGhIjKlMnOpQrStUv")
```

Pinning protects you from newly uploaded versions, not from deletion. Custom Skills are shared across the whole workspace, and any API key with access to that workspace can delete them. Keep Skills that must stay separate in their own workspace, and access them only with keys scoped to it.